`/corporate-legal:closing-checklist`, in the corporate-legal plugin of Anthropic's Claude for Legal, shows what is blocking close along with the critical path. Three other commands in the plugin cover nearby work. `/corporate-legal:integration-management` is a post-closing integration tracker that includes consent tracking. `/corporate-legal:written-consent` drafts a board or committee consent in house format. `/corporate-legal:entity-compliance` tracks entity compliance across jurisdictions.